**Q: Our admin controls plugins and hasn't enabled Finance yet. Am I stuck waiting before I can pull ASC 606 data from contracts in Cowork?**

No, you can start now. For contract to ledger extraction in Claude Cowork, where Claude reads executed contracts and fills a revenue recognition intake sheet with ASC 606 fields, the Finance plugin is an optional starting point. If your admin manages plugins and Finance isn't available to you yet, skip that setup step. The extraction prompt works without the plugin: point Claude at the folder holding your contracts, intake template and policy memo, and ask it to extract the fields and flag nonstandard contracts for your review.